A chief operating officer at an asset manager is preparing a slide for the partners on where an AI model could help the quant group. She needs a short, complete list rather than a collection of anecdotes.

For front-office quantitative research, Anthropic's guide "The AI Investment Firm" names four main use cases for Claude. The first is exploring and backtesting signals in the firm's data and tools. The second is replicating papers on internal data. The third is running the research loop with agents. The fourth is querying an analyst assistant in plain English. In the guide's account, the first two involve Claude Code directly, the third divides the work among planner, researcher and evaluator agents, and the fourth refers to in-house assistants that some firms have built on Claude. Her slide can carry those four headings as written.